**How many accumulators does a multiagent client need?**

The count equals the number of open stream connections. A Claude Managed Agents (beta) client reading the session-level stream plus three thread streams runs four accumulator instances, each gathering preview text for its own connection. The logic inside them can be identical: note the announced `id`, append fragments, swap in the buffered `agent.message`. No thread-specific parsing is required, since the preview events `event_start` and `event_delta` have one shape on both kinds of stream.